`SystemPromptFile` tells the Python Agent SDK to load a custom system prompt from a file rather than receive it as a string. Both of its fields are required: `type` must be `"file"`, and `path` gives the location of the file that contains the prompt. The SDK maps this configuration to the Claude Code CLI's `--system-prompt-file` flag.

```python
class SystemPromptFile(TypedDict):
    type: Literal["file"]
    path: str
```